**Credentials checklist for a Go repository that calls the Claude API**

Run through these items when a repository adopts the Claude API Go SDK, and again whenever its client setup changes.

**Imports carry `/v2`.** The main package, named `anthropic`, and the package of client options share one module path:

```go
import (
    "github.com/anthropics/anthropic-sdk-go/v2"
    "github.com/anthropics/anthropic-sdk-go/v2/option"
)
```

The dependency is added with `go get github.com/anthropics/anthropic-sdk-go/v2`.

**Local development uses the bare constructor.** `anthropic.NewClient()` with no arguments is the preferred form on a developer's machine.

**Each developer has one credential in place.** The bare constructor resolves credentials from the environment. It can use `ANTHROPIC_API_KEY`, or `ANTHROPIC_AUTH_TOKEN`, or a profile left by `ant auth login`. Someone who has logged in with that command does not have to pass anything in code.

**No key is hardcoded.** Search the repository for key literals and remove them.

**Every use of `option.WithAPIKey` has a reason.** The option exists for the case where a specific key must be injected:

```go
client := anthropic.NewClient(
    option.WithAPIKey("your-api-key"),
)
```

If the environment would have supplied the right credential anyway, go back to `anthropic.NewClient()`.

**The key's scope is known.** An API key that is not scoped to one workspace is what the `anthropic-workspace-id` header is for. The header's value is a workspace id of the form `wrkspc_...`, and the Go SDK sets it when the client is constructed:

```go
client := anthropic.NewClient(option.WithHeader("anthropic-workspace-id", "wrkspc_..."))
```

Replace `wrkspc_...` with the id of the workspace you intend to use.